Fatima, the Primary Owner of a Claude Enterprise organization, has learned that Anthropic issued her company a grant, meaning access to a program it applied for. She wants the incident response group to be able to use it today. A custom role does this, and as a Primary Owner (an Owner would also qualify) she can set it up:

1. Open Organization settings > Roles on claude.ai or in the Claude Desktop app.
2. Select "Add role," or open the three-dot menu at the end of an existing role's row and pick "Edit role."
3. On the Details tab, enter a Role name and choose the groups under Groups.
4. On the Models tab, scroll to Grants.
5. Check the box for each grant the role should have and select "Save."

Members of those groups need the role type "Custom" on the Members page.